Adspirer Social Ads, a paid social agent in the Claude marketplace, includes competitor ads research as a built-in feature. It pulls any brand's live Meta and TikTok ads from the public ad libraries. With those ads in view, a user can see which creative and angles are currently running and can brief new concepts against them.